Suppose a dev server is running locally and you want to know whether the app logs errors to the browser console. The Claude Code VS Code extension can send Claude to look, using your Chrome browser. Check the Claude in Chrome prerequisites, then enter an `@browser` prompt in the chat panel's prompt box, swapping in your app's address for the one shown here:

```text
@browser go to localhost:3000 and check the console for errors
```